Creating and managing Zoom resources is the job of the Zoom REST API, and the Meeting SDK and Video SDK are distinct integration surfaces from it. One mixup that crosses this line is treating the REST `join_url` as a payload for joining through the Meeting SDK, when the value is actually a link for a browser. The partner-built Zoom plugin's "REST API 5-Minute Preflight Runbook", in Anthropic's knowledge-work-plugins GitHub repository, flags this error.